**What size do Claude Code workflows default to if I never set one?**

*I'm on Pro and read somewhere that dynamic workflows default to `medium`. Mine seem smaller. What's going on?*

`medium` (fewer than 10 agents) is the general default for the size guideline, the advice Claude gets on how many agents to aim for. There is one exception: if you're signed in on a Pro plan and running Claude Code v2.1.271 or later, the default is `small` (fewer than 5 agents). That likely explains what you see.

You can confirm it in two places. As long as you haven't chosen a value, the row in `/config` labels the current value as the default, and the workflow's `Running in background` line states which size is in force.